Partway through a billing dispute, an electricity provider's chat assistant needs to switch on a second beta feature by adding a value to its `anthropic-beta` header. The conversation so far lives on the server, and the developer hoped to flip the feature on for the next turn.

A Messages API message thread (beta) cannot do that. The set of `anthropic-beta` values is a fixed field, like `model`, and altering any fixed field on a continue request returns a 400 `thread_fingerprint_mismatch`. The change goes into a new thread:

1. Take the full conversation from the application's own copy.
2. Send it with `system`, `tools`, the new header values (still including `message-threads-2026-08-12`) and `"thread": {"type": "create"}`.
3. Continue with `"thread": {"type": "continue", "previous_message_id": "<new response id>"}`, repeating the new values each time.

Switching to another model mid-conversation takes the same three steps.